An exception in the middle of a wait, or an API request that fails for good, must not leave background tool calls open in a Claude Messages API conversation. Python's `finally` clause runs on every way out of a `try` block, so Anthropic's async tool loop tutorial places its cleanup there:

```python
try:
    run_loop()
finally:
    end_running_calls()
```

Here `run_loop()` sends requests and answers tool calls. The function that stops unfinished work and closes each open call with a `failed` result is `end_running_calls()`.